`https://api.anthropic.com/v1/messages`, the regular Messages endpoint of the Claude API, serves both tool use and prompt caching in Anthropic's raw HTTP examples. Those calls send three headers and no others:

```bash
-H "Content-Type: application/json" \
-H "x-api-key: $ANTHROPIC_API_KEY" \
-H "anthropic-version: 2026-10-21"
```

What switches each feature on is the JSON body. A `tools` array of tool definitions enables tool use, and a `cache_control` marker enables prompt caching.